# Design note: an inbox for Anthropic's review notices

This note covers how an internal tool should store and display the notices returned by `GET /v1/compliance/review/notices` in the Claude API's beta Compliance API.

**Storage.** The primary key is the notice's `id` (`rvn_...`). We also keep `organization_id`, the UUID of the organization addressed; `created_at`, when Anthropic sent the notice; and `case_ids`, `kind`, `message` and `respond_by`. The `type` field is always `compliance_review_notice` and needs no column. A notice with empty `case_ids` is labeled as organization-wide, because that is what an empty array means.

**Always show `message`.** This field is the text of the notice, and structured fields cannot replace it. When `kind.type` is `question`, the message explains how to reply. For `warning` and `action_taken`, it explains how to reply if the notice needs an answer.

**Label actions from the nested object.** A notice of kind `action_taken` carries an `action` inside `kind`:

```json
{
  "type": "action_taken",
  "action": { "type": "organization_banned" }
}
```

The inbox shows "whole organization suspended" for `organization_banned` and "warning emailed to the organization" for `warning_letter`. For `other`, it points the reader to the message, which is the only place where the action is named.

**Present `respond_by` with care.** The value is the time by which Anthropic asks for an answer, and null displays as "no deadline". The inbox does not label it as a case's closing time, since the time to respond to a case can end earlier. Nor does the inbox mark a case as changed when the time passes, because missing `respond_by` changes nothing on a case.